A client developer opens a Model Context Protocol (MCP) repository whose name begins with `ext-` and finds several extensions inside. The repository name tells her nothing about which ones are mature.

Under SEP-3392 (created 2026-09-25), she should look at the directory that holds each extension's specification, because that directory shows the stage:

```
specification/experimental/
specification/beta/
specification/stable/
```

These paths sit inside an `ext-<area>` repository. Since the stage belongs to the directory, one repository can hold extensions at different stages, so finding one Stable extension there says nothing about its neighbours. No repository is renamed when a stage changes either. To see whether an MCP extension has advanced, she checks which of the three directories now contains its specification.